A market-intelligence startup produces competitor briefs, and its bill keeps climbing because one large model reads every web page itself. Most of that work is searching and extracting, with little hard reasoning.

Claude Managed Agents (beta) fits this through a multiagent session, in which a coordinator agent delegates to other agents. The startup splits the job in two. A cheap worker, such as "Web researcher" on `claude-haiku-5-5`, does the bulk reading. A lead on `claude-opus-5-6` plans, verifies and synthesizes. The worker's tokens are billed at its own model's rates.

Both agents come from the same Python SDK call, shown here without prompts and tools:

```python
worker = client.beta.agents.create(name="Web researcher", model="claude-haiku-5-5")
lead = client.beta.agents.create(
    name="Research lead",
    model="claude-opus-5-6",
    multiagent={"type": "multiagent_20261001",
                "subagents": {"type": "enabled", "predefined_agents": [worker.id, {"type": "self"}]},
                "workflows": {"type": "enabled"}},
)
```